**Q: In my deployment file, `agent` and `environment_id` take relative paths, so I wrote `vault_ids: [../vaults/team.yaml]`. Same idea, yes?**

No, this field is the exception. In a Claude Managed Agents deployment file synced by the Anthropic CLI's `ant apply`, `vault_ids` takes `vlt_...` IDs, not paths. Apply the vault (the container for credentials) first, then copy its ID from `claude-lock.json`, where `ant apply` records IDs. Each key under `resources` is the file's path as the plan prints it:

```sh
ant apply vaults/team.yaml
jq -r '.resources["./vaults/team.yaml"].id' claude-lock.json
```

Put the full ID into the deployment's frontmatter in place of this shortened one, then apply the deployment:

```yaml
vault_ids: [vlt_...]
```